Minutes after asking Claude Code for a sales export, Tomás realizes he gave the wrong date range. The job is already running on the reporting server, and he wants it halted.

His export is an MCP task, a long job that a Model Context Protocol (MCP) server runs on its own side (Claude Code v2.1.304 or later). He has two ways to stop it: run `/tasks`, select the task and press `x`, or ask Claude to stop it.

Either way, Claude Code stops following the task permanently and sends the server a request to cancel. The server may finish the export regardless, so the stop doesn't guarantee that the work ends. If the server is disconnected at that moment, Tomás should first reconnect it from `/mcp`, because the cancel request needs that connection to go out.